A legal-drafting app has a separate user profile for each lawyer who signs in. Twelve of them work at one firm, and the firm wants its own Claude organization to pay for their usage. The developer's first plan is to have all twelve profiles approved against that organization.

That plan doesn't fit Linked billing, the Claude Platform beta feature for the Claude API in which a customer approves your OAuth app and you bill requests to their Claude organization. Approval creates a connection between the organization and one of your user profiles, and only one profile can link each organization.

Anthropic recommends creating one more user profile that stands for the customer's organization, here the law firm, and linking that one. The twelve personal profiles stay in place. The app sends the firm's profile ID on requests that the firm pays for.